# Which Request Redacts a Memory Version on Each Platform

Redact a Memory Version is a beta endpoint that redacts one entry in a memory's change history. The URL and the credentials depend on where the request goes. All three forms below send `anthropic-version: 2026-10-21` and `anthropic-beta: agent-memory-2026-07-22`. Those two headers and `anthropic-workspace-id` are the endpoint's optional headers. `anthropic-beta` is an array of AnthropicBeta values, and the other two are strings.

**With an Anthropic API key,** call the Claude API at `api.anthropic.com` with an empty POST and a bearer token:

```bash
curl https://api.anthropic.com/v1/memory_stores/$MEMORY_STORE_ID/memory_versions/$MEMORY_VERSION_ID/redact \
    -X POST \
    -H 'Content-Length: 0' \
    -H 'anthropic-version: 2026-10-21' \
    -H 'anthropic-beta: agent-memory-2026-07-22' \
    -H "Authorization: Bearer $ANTHROPIC_API_KEY"
```

**On Claude Platform on AWS,** use the regional host, sign the request with AWS SigV4, and name the workspace in a header:

```bash
curl https://aws-external-anthropic.$AWS_REGION.api.aws/v1/memory_stores/$MEMORY_STORE_ID/memory_versions/$MEMORY_VERSION_ID/redact \
    -X POST \
    -H 'anthropic-version: 2026-10-21' \
    -H 'anthropic-beta: agent-memory-2026-07-22' \
    --aws-sigv4 "aws:amz:$AWS_REGION:aws-external-anthropic" \
    --user "$AWS_ACCESS_KEY_ID:$AWS_SECRET_ACCESS_KEY" \
    -H "x-amz-security-token: $AWS_SESSION_TOKEN" \
    -H "anthropic-workspace-id: $ANTHROPIC_AWS_WORKSPACE_ID"
```

**On Google Cloud (Anthropic managed),** put the project and the workspace ID in the URL, and authenticate with a gcloud access token:

```bash
curl https://claude.googleapis.com/v1/projects/$ANTHROPIC_GOOGLE_CLOUD_PROJECT/locations/global/workspaces/$ANTHROPIC_GOOGLE_CLOUD_WORKSPACE_ID/invoke/v1/memory_stores/$MEMORY_STORE_ID/memory_versions/$MEMORY_VERSION_ID/redact \
    -X POST \
    -H 'Content-Length: 0' \
    -H 'anthropic-version: 2026-10-21' \
    -H 'anthropic-beta: agent-memory-2026-07-22' \
    -H "Authorization: Bearer $(gcloud auth application-default print-access-token)"
```

The workspace is the easiest detail to mix up when moving between platforms. The AWS request carries it in `anthropic-workspace-id`, the Google Cloud request carries it as a path segment after `workspaces/`, and the API-key request names no workspace. Each URL ends in the same `/v1/memory_stores/.../memory_versions/.../redact` path.